**Server logs show `POST /v1/environments` and also `POST /v1/environments/` followed by an ID. Is our app making duplicate environments?**

Only the first of those creates anything. The Claude Managed Agents (beta) API uses `POST` for both creating and updating, and the presence of an ID tells them apart:

```
POST /v1/environments                    CreateEnvironment
GET  /v1/environments                    ListEnvironments
GET  /v1/environments/{environment_id}   GetEnvironment
POST /v1/environments/{environment_id}   UpdateEnvironment
```

A `POST` to the bare collection path makes a new environment. A `POST` to `/v1/environments/{environment_id}` changes one that already exists, and a `GET` on that same path returns its details. To check for duplicates, call ListEnvironments and look at what comes back. All four requests require the `anthropic-beta: managed-agents-2026-04-01` header.